A regional newspaper chain attached network rules for Claude to the sports desk's channel, to a whole Slack workspace, and to the organization. Its developer needs to know whose rule is consulted first.

In Claude Tag (API in beta, Claude Enterprise organizations only), in an environment that Anthropic hosts, Agent Proxy walks through Bundles in this order:

1. Those attached to the Slack channel, including through a claude.ai rule that applies a Bundle in many channels.
2. Those attached to the channel's workspace.
3. Those attached to Slack defaults, which cover every workspace.
4. Wider ones, such as the organization's.

It stops at the first level with a matching domain entry or Bundle credential. Exceptions exist: read-only entries can have a priority the API doesn't show, an allowed request usually still gets a matching credential from a wider level, and channel-only access excludes workspace and wider credentials.